Gareth manages developer tooling at a company with two routes to Claude, and he wants one route tried first and the other kept behind it. He has been searching the Claude apps gateway config for a priority number to set.

Position does that job. In `gateway.yaml`, `upstreams` lists the places where inference can go, and the list is ordered. For each request, the gateway forwards to the first upstream that resolves the requested model. One more rule affects the walk down the list: an upstream whose `groups` list excludes the developer is passed over. Gareth puts his preferred entry on top:

```yaml
upstreams:
  - provider: anthropic
    auth:
      api_key: ${ANTHROPIC_API_KEY}
  - provider: anthropic
    base_url: https://upstream-gateway.internal.example.com
    auth:
      api_key: ${PROXY_KEY}
```

If the first entry had a `groups` list excluding a given developer, that developer's requests would skip it.